**Can a banned user wait it out or verify their identity?**

*A customer's Claude API user profile shows a `ban`. I figured it expires eventually, or they pass an ID check and come back. Which is it?*

Neither. In the `enforcement_actions` array of a beta user profile, an action of type `ban` means Anthropic has stopped serving the end user where the ban applies and does not plan to serve them there again. Its `action` field is always `null`, because the end user cannot clear a ban. Its `expires_at` field is also always `null`, because a ban has no end date. The identity check route you have in mind belongs to a `restriction` whose `action` is `verify`. The array is absent under the `user-profiles-2026-09-04` and earlier beta headers.